**Q: I understand that Claude Tag bundles flow down from all of Slack to workspaces to channels. Does Claude's memory work like that too, with one shared memory for the whole organization at the top?**

It doesn't. Claude Tag memory is scoped, but by different rules than bundles, and there is no organization-wide memory at all. The rules are:

- Each Slack channel keeps its own notes.
- Workspace notes saved from public channels are read across that workspace.
- A private channel reads the workspace notes but writes only to its own store.

So Claude in a private channel can draw on workspace notes that came from public channels, while anything it saves in that private channel goes into the channel's own store and not into the workspace notes.